**Which Anthropic URL goes in the sign-in button's link?**

*Beginner question: the example has `href="/auth/claude"`. Is that a Claude endpoint, or should I swap in an Anthropic address?*

It's a path on your own server. For the sign-in button of Claude Platform OAuth (a beta service), the `href` points to the route on your back end that starts the sign-in. `/auth/claude` is the value Anthropic's sample uses:

```html
<a class="claude-button" href="/auth/claude">
  <!-- inline Claude logo SVG -->
  Sign in with Claude
</a>
```

When a user clicks, the browser requests that route from your application. If your back end begins the sign-in at a different path, put that path in the `href`.